**Pre-launch checklist: a tutoring app that compacts old lessons**

Use this before shipping keep-tail compaction, the beta Messages API pattern that sends older messages for summarizing and places the newest ones, untouched, after the summary block. The first two items are alternatives. Their thinking notes apply when the app returns thinking blocks on a Claude model with preserved thinking.

☐ **Cut option A: count whole turns.** A turn is a student's `user` message and the reply to it. In Python:

```python
split = -2 * KEEP_TURNS
older, recent = history[:split], history[split:]
```

The division lands after a reply and ahead of the next `user` message, which the cut-position condition for kept thinking accepts.

☐ **Cut option B: reuse a past request's boundary.** Pass the compaction request precisely the `messages` that the earlier request carried. Everything appended to the history after that request becomes the tail. This placement also meets the cut-position condition.

☐ **The other thinking conditions.** A correct cut settles one condition. Thinking in the kept turns stays valid only while all conditions for kept thinking continue to hold.

☐ **Model portability.** If the app may move between clouds, pick from Claude Haiku 5.5, Sonnet 5, Sonnet 5.5, Opus 4.8, Opus 5 or Opus 5.5. These six have keep-tail compaction on the Claude API, Amazon Bedrock, Amazon Bedrock (bedrock-runtime), Claude Platform on AWS, Google Cloud (Google managed) and both Microsoft Foundry hostings (Anthropic and Azure).

☐ **Wider choice on two platforms.** If the move is limited to Google Cloud (Google managed) or Foundry hosted on Anthropic, nearly any Claude API choice carries over. The two share one list, and Claude Mythos Preview is the only Claude API model missing from it.